With a file open in VS Code, you can reach the Claude Code extension's chat panel, where your conversation with Claude appears, by clicking the Claude icon in the editor's top right corner. With no file open, look to the Status Bar instead. The item there labeled **Claude Code** brings up the chat panel in both situations, file or no file.